Two Infor M3 calls, MMS200MI_GetItmPrice and OIS100MI_SearchQuotation, are marked "not used" in the sample plant profile for an M3 plant in Claude for Manufacturing. The same entry shows MMS200MI, MMS060MI, PMS100MI, OIS100MI head, MWS411MI, PPS200MI and CRS620MI as calls that answer. This status record sits in the M3 form of the plugin's `### ERP scope` section, on the line named Calls.